**I started `claude remote-control` in my terminal. Is that enough for a project thread to show my app in the iOS Simulator pane?**

Not for the simulator pane. In Claude Code Projects (public beta), a thread that runs on your computer through Remote Control can run your app in the iOS Simulator pane, but using that pane requires turning Remote Control on from the Claude desktop app on a Mac.

In the desktop app on your Mac, set the Remote Control dropdown to **Continue and start new sessions** or **Only start new sessions**, and add your app's folder to the **Folders** list in settings. The Mac needs Claude Code v2.1.302 or later. Then ask in the project conversation for the task to run on your computer, and leave the app open while the thread works.